Jarred Sumner had a large test suite written in a third language, TypeScript, for the Bun migration from Zig to Rust. Anthropic's July 16, 2026 code migration guide notes that this will not be the case for most projects. Mike Krieger took another route for his Python-to-TypeScript port: he created a parity harness of seven real-world scenarios and considered any behavior change a bug to be fixed.